Storage for the Claude API memory tool (Claude 4 and later models) sits entirely inside the developer's application, which determines where the data goes and how it is kept. The handler, meaning the application code that runs Claude's memory requests, translates the `/memories` path prefix into real storage. A per-user directory is one option, and keys in a database are another. For security, the handler must confine every operation to `/memories`, a safeguard called path traversal protection.